**Q: I just installed the Claude desktop app and I'm looking at the login screen. What are my sign-in options, and are they different from the website?**

They are the same. Whether you open Claude in a web browser at claude.ai, in the Claude desktop app, or in a Claude mobile app, you see two ways to log in to your Claude account. The first is "Continue with Google," which signs you in with your Google account credentials. The second is "Continue with email," where you type your email address and Claude sends you a message containing a login link. Choose Google if you want to use those credentials, and choose email if you would rather log in with your email address.